Setting `anthropic-version` is how a raw HTTP caller selects the API version of the Claude API. The header is required, and its value is `2026-10-21`. In a cURL command it is passed with the `-H` flag as a single quoted string made of the header name, a colon and the date. A streaming request, one whose body contains `"stream": true`, carries the same line as a basic message request.

```bash
-H "anthropic-version: 2026-10-21"
```